Client authentication setup for a Linked billing (beta) app has four steps, starting on the app's **Client authentication** tab in the Claude Console. First, choose the **Identity provider** that signs the back end's tokens. Second, define which tokens match, keeping the match tight because `auth.claude.com` accepts any token that fits. Third, click **Save**, after which the tab shows the **Expected audience**. Fourth, configure the provider to issue client assertions (short-lived JWTs proving a request comes from the app) with precisely that audience in the `aud` claim.